**Just give me the curl to delete an external key config straight against Anthropic's API.**

Here is the direct call to the Claude API's Delete External Key endpoint, part of the beta organization API:

```bash
curl https://api.anthropic.com/v1/organizations/external_keys/$EXTERNAL_KEY_ID \
    -X DELETE \
    -H 'anthropic-version: 2026-10-21' \
    -H "Authorization: Bearer $ANTHROPIC_API_KEY"
```

Set `EXTERNAL_KEY_ID` to the ID of the External Key and `ANTHROPIC_API_KEY` to your API key, which is sent as a bearer token in the `Authorization` header. Success returns HTTP 200 with `type` equal to `"external_key_deleted"`. The request is rejected if any workspace still references the config. Claude Platform on AWS and Google Cloud (Anthropic managed) use different URLs and credentials.